**When spawning threads one by one stops being enough**

A research request can outgrow what a few subagent threads cover. At that size, a lead in Claude Managed Agents (beta) should change mechanism while still sending each question to the same cheap worker. The threshold is not a number in the configuration; it is an instruction in the lead's `system` prompt, and the mechanism it names is the workflow run:

```text
When there are more questions than a few spawns can cover, start a workflow run that gives each to Web researcher.
```